**Q: I've built a couple of Claude Cowork skills that save me time, and I figured they're basically personal shortcuts. Is that how HubSpot's product people treat them?**

Sejal Parikh, Staff Product Manager at HubSpot, takes the opposite view. She said the biggest shift for her with Claude Cowork was "thinking about skills as team assets, not personal ones." A skill, in her usage, captures a workflow for a repeatable task. Her reasoning was that if she has built a workflow that saves her 30 minutes a day, her whole team probably needs it too. Her team therefore shares its skills for repeatable tasks so that anyone on the team can use them.